A retail company on a Claude Enterprise plan has data analysts who want Claude Code to publish dashboards as web pages, and contractors who don't need that ability. Omar, who administers the account, has only found the switch that covers everybody at once, and he wants something narrower.

The pages are artifacts: live, interactive pages that Claude Code publishes from a session to claude.ai. On Enterprise plans with role-based access control, artifacts can be scoped to specific roles. Omar goes to **Organization settings > Roles** in claude.ai, edits a role, and sets its **Artifacts** permission, repeating this for each role he wants to adjust. The role permission comes in addition to the organization-wide **Artifacts** toggle under **Organization settings > Artifacts**, which enables or disables artifacts for the whole organization. Role scoping applies only to Enterprise plans that have role-based access control.